**Branching on the input before touching the shell**

Code that always reads a command string out of Claude's shell requests assumes a field that can be absent. Claude may send either of these inputs through the Claude API:

```json
{"command": "ls -la *.py"}
```

```json
{"restart": true}
```

The first asks the application to run something, and the second asks for a new session and needs no `command`. These follow the parameter rules of the bash tool (`bash_20250124`): `restart` is an optional field, while `command` is mandatory except when a restart is requested.